**Q: I saved a token in a Managed Agents vault credential last week and lost my copy. Can I fetch the credential through the API and read the value back?**

You can't. Claude Managed Agents (beta) treats the secret values in vault credentials as sensitive, write-only fields, and API responses never return them. The rule covers five fields:

- `token`
- `access_token`
- `refresh_token`
- `client_secret`
- `secret_value`

You supply these values when registering a credential for a third-party service, and no response echoes them back. That holds whether the secret is a fixed bearer token for an MCP server, part of an OAuth setup, or the value behind an environment variable. A vault therefore doesn't work as a place to look up a secret you've misplaced.